An operator wants to confirm every payment that Claude requests through a tool before it goes out. The fitting design on the Claude API puts the confirmation inline, just before your code calls the function, in a manual agentic loop instead of the beta tool runner. Where the runner is already in place, the gate depends on the SDK. In Python, appending messages with `runner.append_messages(...)` still lets the function run. A `break` out of the loop prevents it but leaves the call pending, which is why it must be preceded by `runner.close()`.